**Generate Diagnostic Report for a failed import**

**Help > Troubleshooting > Generate Diagnostic Report** is the step to take in Claude Desktop on third-party (3P) when a claude.ai import that failed with an error code still fails after a retry. Open it before you quit the app and click **Export to file**. Review what the report contains. Then send your administrator the report's `.zip` file along with the code, if the wizard shows one. The administrator can pass both to your Anthropic representative.